Once you're ready to publish a plugin that went to Anthropic's directory from a private repository, change the repository to public on GitHub. Next, open the plugin's page in the developer portal at claude.ai/directory/manage and select **Check for new commits**. Validation, submission and scanning work on a private repository, but publishing doesn't, and the plugin's page says so in the meantime with **Publishing needs a public repository**.